A customer success manager has a complaint about how her team uses AI agents. One person gets a useful finding in a private session, and nobody else ever sees it. She wants those findings to land in the place where the team already talks.

The Slack plugin's listing in the claude.com marketplace speaks to this. It claims: "By embedding Slack-native search and messaging intelligence, the plugin transforms Slack into the interactive layer where agent insights become team-visible work."

The plugin connects Claude Cowork directly to a Slack workspace through the official Slack MCP server. Its listed capabilities include surfacing discussions and composing and editing messages to be sent to Slack. After connecting her workspace, the manager could ask it to surface a discussion on a customer topic, then compose a Slack message that shares the result with her team.